**I'm building a research agent on Claude Managed Agents. I'd love for it to look things up online, but I was told web access is all or nothing. I only want it reading a handful of documentation sites. Am I stuck?**

It isn't all or nothing. Claude Managed Agents, which is in beta, includes built-in web search and fetch tools: search queries the web, and fetch retrieves the content at a URL. You can optionally limit them by domain in one of two styles. An allowlist names the domains the agent may use, which matches your case of a few documentation sites. A blocklist names the domains to keep out, which suits an agent that should range widely but skip certain sites. The domain restriction is optional, so the tools also work without either list.